**We had a burst of PR activity and some events never started our GitHub-triggered Claude Code task. I figured extra events get queued and run later. Do they?**

No, events over the limit are dropped. GitHub webhook events for Claude Code cloud scheduled tasks (formerly routines, in research preview) have hourly caps at two levels: one for each task and one for the account. Once a cap is exceeded, further events are discarded until the window resets.

A cap is only one possible cause of a missing session. Pull requests from forks don't start sessions, and by default neither does opening or updating a draft. On a public repository, check that the PR's author and whoever caused the event both have write access.